For one prospect, a caterer named Joanne has a client willing to introduce her. For another she has only a front-desk number. She wants her call list to reflect that difference.

The lead-finder skill in Anthropic's Small Business plugin captures it as reachability, which is 20% of a lead's score. Reachability measures how directly the owner can get in front of the decision-maker:

| Route | Score |
|---|---|
| Shared customer or mutual connection who would introduce | 10 |
| Named decision-maker with a verified direct contact | 8 |
| Named decision-maker, contact inferred but unverified | 6 |
| Named person, but not the decision-maker | 4 |
| General company contact only | 3 |
| No contact route found | 1 |

Joanne's first prospect scores 10 and her second scores 3. At a weight of 0.2, that gap is worth 1.4 points in the overall score.